**Waiting for the UTC month to turn during pre-launch testing**

Before your OAuth app is live, a linked customer can set their spend cap for it no higher than $50 USD. Once requests billed to them through Claude Platform linked billing (beta) reach that amount, there is no higher cap to choose, and the refusal holds until the start of the next month in UTC. Throughout that wait, the Claude API responds with `402 linked_organization_spend_limit_reached`.